Appliance repair technicians ask a Rust-based field assistant questions about service manuals. So far the developer has copied passages out of each PDF into the prompt by hand, and wants Claude to receive the actual file.

The Anthropic Rust SDK (beta) supports file uploads in three moves. An `Upload` value describes the file. `client.files().upload()` sends it and returns a file object with an `id`. `DocumentBlockParam::from_file_id()` then creates a document block that refers to the file by that ID, for use in a message.

```rust
let upload = Upload::from_path("dishwasher-manual.pdf")
    .await?
    .content_type("application/pdf");
let file = client.files().upload(upload).await?;
let document = DocumentBlockParam::from_file_id(&file.id);
```

The upload call is awaited, and `file.id` is the link between the uploaded manual and the message that mentions it.